To read a Claude Enterprise organization's plugin marketplaces, a caller needs a key holding one of three scopes. On an Admin API key, either `read:plugins` or `read:org_audit` is enough. On a Compliance Access Key the scope is `read:compliance_org_data`, and it counts only during the time the Compliance API is enabled. These are the accepted credentials for the Plugins API's List Plugin Marketplaces endpoint, `GET /v1/organizations/plugin_marketplaces`.